Devraj builds next year's tooling budget for a 300-engineer insurance firm. The infrastructure team wants to put a company-run sign-in and access service in front of Claude Code, and he has left two rows blank in his spreadsheet: "software license" and "fee per user."

For the Claude apps gateway, both rows stay empty. The gateway carries no separate license and no per-seat fee, because it is part of the `claude` binary.

Two costs do belong in his sheet. The first is inference, meaning the model usage itself, which the firm pays for through its existing commitment. The second is the compute that the Claude apps gateway runs on. Devraj should ask the infrastructure team for a hosting estimate and forecast model usage against the commitment the firm already has.